**Can I save time by wiring up a customer's bucket and key while their EFS approval is still pending?**

Wait for the approval. For Enterprise Frontier Safeguards (EFS), which is in beta for customer traffic, the sequence for customer-held storage is to onboard the customer up to Anthropic's approval and then set up that customer's bucket and key. A customer who holds their own must be eligible, whether or not your offering is promptable (end users send open-ended prompts and get open-ended output). In the usual flow, you check eligibility on your own systems, mark the customer's user profile as eligible, and Anthropic approves or declines. If Anthropic told you that your customers apply directly, follow the separate onboarding steps for that case instead.